An operations director oversees three plants and is tired of folders full of daily report copies, with people saving over yesterday's file by mistake. She wants one place per plant that stays current.

The morning-plant-pulse skill in the Claude for Manufacturing plugin keeps one Operations Command Center dashboard per site, with a 14 and 30 day trend. The first run creates it, and every later run updates that same dashboard, so nobody has to save over yesterday's page.

The skill looks for the dashboard in a fixed order. It checks the stored URL on the `## Dashboards` line of the Open work page. Next it does an exact-title lookup for "<Site>: Operations Command Center". Only when neither finds anything does it create a dashboard. A scheduled run has no memory of earlier runs, so it looks every time.